**Q: New to this. When Claude's code calls one of my tools, what information do I receive about that call?**

Each call comes as a separate `tool_use` block. This applies to programmatic tool calling (PTC), where Claude writes code in the code execution environment and that code invokes your tools. In the Claude Cookbook PTC tutorial of November 24, 2025, run on `claude-sonnet-4-6`, every block named the tool and carried a unique ID starting with `toolu_`, a caller showing where the call came from, and a JSON input. One `get_expenses` block had this input:

```json
{"employee_id": "ENG007", "quarter": "Q3"}
```

The tutorial's loop, written with the Anthropic Python SDK, reads these values from each `BetaToolUseBlock` as `block.name`, `block.id`, `block.caller["type"]` and `block.input`.